Cost levers on the Claude API, such as prompt caching, batch processing, effort and model choice, pay off according to the shape of the workload, not according to the list of what exists. Cost optimization therefore profiles where the tokens go, either by measuring with the Usage and Cost Analytics API or by estimating from the code. Because measured reports blend the whole organization, optimization effort follows the spend of the project being audited rather than the organization-wide mix.